Nadia maintains a client library used by a weather startup. When a call waits too long, the library gives up and hands back an object that looks just like a server's failure reply. Users keep filing bugs against the server, which never sent anything.

The Model Context Protocol (MCP), specification version 2026-07-28, currently assigns no error codes to errors that are purely local to an implementation, such as a request timeout raised inside an SDK. Implementations that surface local errors in JSON-RPC-shaped structures should ensure that they cannot be mistaken for errors received from the peer, the other side of the connection.

Nadia makes her timeout clearly distinguishable from a received error. She does not take a number from `-32020` to `-32099`, since undefined codes there MUST NOT be emitted. Future specification versions may define standard codes for common local error conditions in that reserved sub-range.